**Explain it like I'm new: in Google Cloud federation to the Claude API, what gets traded for what?**

Your workload hands over a Google-signed identity token for its attached service account and receives a short-lived Claude API access token in return. That exchange is Workload Identity Federation.

Two pieces of setup come first. You register the Google issuer, `https://accounts.google.com`, with Anthropic, and you bind the Google service account to an Anthropic service account. After that, Anthropic validates incoming Google tokens directly through standard OpenID Connect (OIDC) discovery, with no extra Google Cloud configuration.

The workload gets its Google token from the instance metadata server, which is available on Cloud Run, Cloud Functions, App Engine, Compute Engine, and GKE with Workload Identity.